**I set `session_name` on one Bedrock upstream in our Claude apps gateway. Does that cover the others too?**

No, it's set per upstream. For per-developer AWS cost attribution, put an `assume_role` block with `session_name` on every `bedrock` upstream and every `mantle` upstream (the provider for Amazon Bedrock's Mantle endpoint) in `gateway.yaml`.

The exception is any upstream that authenticates with `aws_bearer_token`. Such an upstream can't take `assume_role`, because assuming a role needs SigV4 source credentials, and the gateway refuses to start if both are set. Requests through a bearer-token upstream stay under one principal in AWS.

Check versions as well: `assume_role` needs a gateway running Claude Code v2.1.281 or later on `bedrock` upstreams and v2.1.318 or later on `mantle` upstreams.